# Decision guide: what to ask Claude after a first feedback analysis

Once the Claude app has analyzed your customer feedback and delivered its files, the next step depends on what is still missing.

| Your need | Next step in Claude |
|---|---|
| Files that look more polished | Give specific design direction |
| Priorities by customer group | Compare segments |
| An explanation for feedback that conflicts with metrics | Use a Claude Project with usage analytics |
| The same analysis on a regular basis | Create a skill |

**Choose design direction** when the content is right but the presentation is plain. Claude picks up on design language and quality cues when it creates files. Review the first output, then name what you want: premium typography and sophisticated color schemes for a document, or charts, comparison tables and callout boxes for a spreadsheet.

**Choose a segment comparison** when totals blur the differences between groups. Asking how the top three pain points vary between enterprise and SMB (small and medium-sized business) customers shows whether you are solving the right problems for your highest-value segment, and it can surface unique needs.

**Choose a Claude Project** when words and behavior disagree. Feedback records what users say, while usage data records what they do. With the feedback analysis and usage analytics uploaded to the same Project, you can ask Claude why users describe a feature as slow when logs show fast average response times.

**Choose a skill** when you have refined the workflow and expect to repeat it. A skill is a reusable bundle of instructions, templates and preferences that removes repeated explanation and keeps outputs consistent. Ask Claude to help create one that captures your data sources, analysis methodology and preferred output structure.